A sales operations analyst at a logistics firm has moved past one-off lookups. He is studying a set of companies and a market, wants extra details added to his records, and wants to keep watch on the web over time. The Parallel plugin for Claude addresses this kind of work through its CLI skills, meaning the skills tied to Parallel's command-line interface. According to the plugin's marketplace listing, the CLI skills add three capabilities: data enrichment, FindAll and web monitoring. The listing names company research and market research as what they are for. Data enrichment means adding web-sourced fields to lists, which matches his records, and web monitoring matches his wish to keep watch. These capabilities come in addition to the plugin's web search, web research and web scraping for public pages.